A one-off check has nowhere to defer an Access Transparency event that no checkpoint of Anthropic's beta transparency log covers yet. It gives a covering checkpoint up to a minute to appear, and failing that labels the event not yet covered. Try again later, and treat a repeat result on runs a day or more apart as a verification failure, escalated as for exit status `1`. That describes `axt-verify events FILE`, which ends with status `3` here. The scheduled `axt-verify run` instead remembers the pending event, retries on later runs, and fails it after 24 hours.